**`resource_link` items in `app.downloadFile`**

`resource_link` items don't belong in the `contents` of an `app.downloadFile` request, the call through which an MCP App saves files to the user's device. Claude doesn't fetch links for the view, the rendered instance of the app's UI that sent the request. A request made up only of `resource_link` items is refused. One that mixes them with files can be refused too. Each file's data and name should travel inside the request, as an item of type `"resource"` with a `uri` and either `text` or `blob`.